# Troubleshooting: custom role permissions stopped applying (Claude Enterprise, SCIM)

**Symptom.** A member of a Claude Enterprise organization had the access granted by their group's custom role, then lost it. The audit log shows no role change.

**Background.** A member whose role is Custom starts with no default capabilities or permissions. Everything they can do comes from the custom roles assigned to their groups. User, Admin, and Owner work differently because they include built-in permissions. Owners, Primary Owners, and custom roles with User Management set to "Can manage" can pick "Custom" in a member's role dropdown, and group mappings can assign it at scale by mapping an identity provider (IdP) group.

**Likely cause.** If the provisioning mode is SCIM directory sync and group mappings are enabled, the IdP group-to-role mapping sets each member's role, and the sync manages it instead of the Members page. A "Custom" role set before mappings were enabled, or set some other way, keeps working until the next full sync. That sync recalculates the role and reverts it to the mapped one, and the reversion is not recorded in the audit log.

**Fix.**
1. Add the member to an IdP group that is mapped to the "Custom" role in Organization settings > Organization and access.
2. Run a sync.

**Related SCIM behavior.** Synced groups carry a sync indicator in the groups list and accept custom roles and spend limits just as manual groups do. Their members are managed in the IdP, and Claude can't rename or delete them. The "SCIM Sync" button beside "Add group" refreshes groups from the IdP manually.